Priya runs the network for a team whose build hosts reach the internet only through an egress proxy, the gateway for outbound traffic. The proxy wants a fresh credential, which an in-house script prints on demand, and she has been pasting its output into configuration by hand.

Her hosts run the Claude Code self-hosted runner, the process that executes cloud sessions on a company's own machines (public beta on Team and Enterprise plans). Its `--proxy-authorization-command` flag runs a shell command for every proxy connection and sends the trimmed stdout as the `Proxy-Authorization` header value. She adds it to the runner's other flags:

```bash
--proxy-authorization-command /usr/local/bin/print-proxy-header
```

The environment variable form is `SELF_HOSTED_RUNNER_PROXY_AUTHORIZATION_COMMAND`, and the setting is unset by default. `HTTPS_PROXY` or `HTTP_PROXY` must be set, Claude Code must be v2.1.238 or later, and `--proxy-authorization-file` can't be used alongside it.